**`query-docs` (Context7 tool)**

`query-docs` is the documentation-retrieval tool of the Context7 plugin for Claude Code, a third-party plugin maintained by Upstash. It fetches documentation for one specific library, and it ranks what it fetches by relevance to the question that the user asked. The plugin's README lists it beside one other tool, `resolve-library-id`, which has a different job: searching for libraries and returning their Context7-compatible identifiers and available versions.